**Choosing an axt-verify command: `run`, `checkpoint` or `events FILE`**

Three commands in `axt-verify`, the open-source verifier for Claude Platform's beta Access Transparency transparency log, answer three different questions. A checkpoint here is the signed statement that commits to all log entries so far.

| Your question | Command |
| --- | --- |
| Is the log intact, and are recently served events in it? | `run` |
| Is the latest checkpoint valid and an append-only extension? | `checkpoint` |
| Are events I already hold still committed? | `events FILE` |

**Pick `run` for ongoing monitoring.** It is the command to schedule, daily at minimum, and hourly is reasonable:

```bash
axt-verify --org 25f6429a-3293-49bf-afed-cb312911554b \
  --state /var/lib/axt-verify/25f6429a-3293-49bf-afed-cb312911554b.state \
  run
```

It checks the newest checkpoint's signature and origin line and proves the log extends the checkpoint saved last time. It then pages through Access Transparency events on the Activity Feed, rebuilds their leaves, verifies inclusion proofs, and compares already verified events with its records. The new checkpoint and its progress go into the `--state` file for the next run.

**Pick `checkpoint` when events are not the question.** It performs only the checkpoint and append-only steps.

**Pick `events FILE` for copies you hold,** such as your own export or an auditor's sample. It proves each one is still committed under the current checkpoint, and it neither reads the feed nor touches the state file.

**No single command spots an old event changed on the feed.** `run` re-reads only the last 7 days of events. Keep your exports, re-export the older range from the Activity Feed, and compare it with your copies. The re-export can also go through `events FILE`.